**Owner approval in the grant-rfp-writer skill**

The grant-rfp-writer skill in Anthropic's Small Business plugin does not treat a passed pre-submission check as permission to send. Once that seven-point check is done, the owner must approve the submission explicitly. The owner is shown what is going, to whom, and by when. They also see what the submission commits the organization to, which the skill lists as the certifications, the delivery obligation, and the reporting that follows a win.